Three problems tend to surface late in a modernization run that had no readiness check: dependency maps are wrong because half the source is missing from the tree, tests cannot run for lack of a build toolchain, and metrics quietly get worse because analysis tools are absent. That is the reasoning stated by `modernize-preflight`, the first command of the code-modernization plugin in the anthropics/claude-plugins-official repository. So that the user sees all such problems together, Claude is instructed not to stop at an early failure but to finish all the checks and deliver a single, complete readiness report.